Model, token limit and prompt for a batched Claude request live in a class of their own in Java, separate from `MessageCreateParams`. A developer who passes a `MessageCreateParams` to `Request.Builder.params(...)` is handing over a type that the method doesn't take. The settings have to be rebuilt in the class that the Anthropic Java SDK defines for Message Batches API requests, `BatchCreateParams.Request.Params`:

```java
BatchCreateParams.Request.Params params = BatchCreateParams.Request.Params.builder()
    .model("claude-opus-5-6")
    .maxTokens(16000L)
    .addUserMessage("List three uses for baking soda")
    .build();
```